**Worked example: one visit to the new Claude Organization settings menu**

Priya's company uses Claude on the Team plan, and her Organization settings already has the new menu that Team and Enterprise plans are getting. She has four things to do: invite a new colleague, check for requests, change one of her own settings, and get back to Claude.

She starts with the invitation. The control for inviting members is the plus button at the top of the page, so she selects it without opening any menu section.

Requests come next. Priya's organization does not have Home, a page that only some organizations have, so she selects the bell at the top of the page and sees notifications and requests there. Her friend Marcus works at a company whose organization does have Home. For him, the notifications and requests are on Home instead of behind the bell.

The third task concerns Priya's own settings, which are separate from the settings of the organization. The way to reach them is to leave Organization settings by opening the profile menu and selecting "Settings."

Had she wanted only to return to Claude, she would have looked at the bottom of the menu for "Back to app" and selected it. That option is conditional. It is the route back for people who see it, and not every menu is certain to show it.